`Thinking` in the C# and Go SDKs, `thinking` elsewhere, is the Claude API request field that chooses a thinking mode. To get adaptive thinking, in which Claude determines when and how much to reason, set it to `{type: "adaptive"}` and include no `budget_tokens`. The field is optional on models where thinking is always on or on by default. Claude 5 and later models and Claude Mythos Preview think when it's absent, while on other models an absent field means thinking is off. The explicit Python SDK form:

```python
thinking={"type": "adaptive"}
```